Silent footage or model-babbled phonemes, and wasted credits with them, are the outcome that one rule for spoken AI video is meant to prevent. The stated cause is a generic action prompt with no quoted speech in it. Quoted lines must therefore be in the prompt before generation begins, and when the user has provided none, Claude writes 4-12 seconds of dialogue suited to the brief and surfaces it in the plan summary first. Both the warning and the requirement come from the QuickDesign CLI skill (`quickdesign`), which defaults to the Seedance 2.0 R2V video model.